**Apps, permissions and folders on day one**

Preparing a first task comes down to three questions: which apps Claude should be connected to, which permissions model the user prefers, and whether Claude should have access to a folder. They match the three first-time actions in Anthropic's product guide for Claude Cowork: connect apps, review the permissions model, and grant folder access. Only the folder step carries the label "Optional".